Being served by the Compliance API does not make a signing key trustworthy. To decide whether to keep one, a verifier for Anthropic's beta Access Transparency log calculates a fingerprint locally, the SHA-256 over the bytes obtained by base64-decoding the key's `public_key`, and looks it up in the Published key fingerprints table. Keys absent from the table are dropped, as are keys using an algorithm the verifier lacks. Each surviving key is held together with its dates from the table. This filtering is applied to the verifier key set at the start of every run.